The `budget_tokens` field, which sets a token budget for thinking, draws a 400 from the Claude API on Claude Opus 5.6, Claude Sonnet 5.6, Claude Opus 5.5, Claude Opus 5, Claude Fable 5, 5.1 and 5.2, Claude Opus 4.8 and Claude Opus 4.7. Its replacement on those models is adaptive thinking:

```json
"thinking": {"type": "adaptive"}
```

Older models that still accept `budget_tokens` impose a rule of their own. The value has to be smaller than `max_tokens`, and a budget equal to or above it also fails with a 400.